Claude Models on Google Cloud (Anthropic managed), the Google Cloud platform that Anthropic operates, follows the first-party Claude API for feature availability. A specific list of features departs from that rule. It includes fast mode, MCP tunnels, self-hosted sandboxes and user profiles, each with its own status or conditions on this platform. For a feature outside the exception list, such as PDF input or citations, the first-party Claude API status applies.